**Why am I seeing `session.thread_created` when my agent only consulted its advisor? And a workflow run produced several more.**

Both are expected in Claude Managed Agents (beta). The `session.thread_created` webhook fires whenever a new multiagent thread opens, and that happens in two situations: an additional agent called by the session's agent is starting work, or the session's advisor is being consulted. It also fires for each thread of a workflow run, which explains the extra events. The other two thread webhooks fire for workflow-run threads too. `session.thread_idled` reports that an agent in a multiagent interaction is waiting for input, and `session.thread_terminated` reports that a child thread terminated.